**Whose quotas limit Claude's access to Google data**

Google's API quotas determine the rate limits on Claude's requests for email, calendar events, and Drive files. Answering one complicated question can take Claude several API calls rather than one. Both points are current limitations of the Google Workspace connectors for Gmail, Google Calendar, and Google Drive in Claude.